**Q: I'm new to the claude-for-manufacturing plugin. Once a quality register row gets written, what reads it, and which workflows does it belong to?**

The Quality Register dashboard is the consumer. It is rebuilt from every row in the register on each run that writes one, so a single new or updated row triggers a rebuild from the full set. The rows come from two skills: `ncr-writeup`, which writes up nonconformance reports (NCRs), and `root-cause-capa`, which adds the investigation. The quality register record contract serves two of the plugin's numbered chains of skills. Chain 2 runs from inspection to CAPA (corrective and preventive action), and chain 5 runs from a supplier escape to an alternate source.